If your application calls Claude Models on Google Cloud (Anthropic managed) and its prompt cache starts missing unexpectedly, a stable tool exists for finding where consecutive requests diverged. The same tool is stable on the Claude API as well. It reports whether the model, system prompt, tools or message history changed, and its name is cache diagnostics.